Every week the help channel at a regional bank's back office gets several posts about VPN trouble, often from different people describing the same problem. The channel owner, Sergei, forwards each one to the network specialist and points out the repeats by hand.

Claude Tag's channel memory, where Claude keeps its instructions for a channel, can hold this rule. When the same kind of request keeps coming in, the owner can add who handles it and how to treat duplicates. Sergei adds that VPN requests go to Nadia, the network specialist, and describes what he wants done when a post repeats an earlier one. Claude then applies the instruction to every later request in that channel. Anyone in the channel can read the entry and correct it.